**Python. Must `configs` spell out every browser action, or just some?**

Only the ones you're changing. In the beta browser toolset of Anthropic's Python SDK, each action, such as `navigate` or `read_console`, is called a member, and `configs` holds settings keyed by member name. Any member you leave out isn't changed.

```python
browser = MyBrowser(
    backend, configs={"read_console": {"enabled": True}, "navigate": {"enabled": False}}
)
```

Here `MyBrowser` is your driver, a subclass of `BetaAbstractBrowserToolset20260801`, and `backend` is the argument your class takes. The example turns `read_console` on and `navigate` off. It assumes the class implements `read_console`, because enabling an unimplemented member is a configuration error unless the class overrides `execute`.